Staging runs on Docker Compose and production on Kubernetes at a language-learning app whose Claude assistant uses internal vocabulary tools. The developer wants shutdown scripts for two cases, an emergency and a planned retirement, and is unsure whether the commands differ.

For MCP tunnels on Claude Platform (research preview), which connect Claude to MCP (Model Context Protocol) servers, stopping the tunnel stack is the first step in both cases. A Helm deployment uses one command for breach response and teardown alike:

```bash
helm uninstall mcp-tunnel -n mcp-tunnel
```

Docker Compose differs by case. Responding to a suspected breach adds a zero timeout:

```bash
docker compose down --timeout 0
```

A normal teardown uses the plain form:

```bash
docker compose down
```

Neither script should end there, because both procedures go on to archive the tunnel.